Without a configured enforcement posture, approval matrix and practice-area mix, cease-and-desist (C&D) work in Anthropic's IP Counsel plugin is not supposed to begin. Those settings live in a practice profile, `~/.claude/plugins/config/claude-for-legal/ip-legal/CLAUDE.md`, which Claude reads before anything else. A missing file or leftover `[PLACEHOLDER]` markers trigger a message that starts "This plugin needs setup before it can give you useful output" and points to `/ip-legal:cold-start-interview`. This check is step one of the `cease-desist` skill in `ip-legal`, part of the `anthropics/claude-for-legal` repository.